**I'm about to hook the CMS Coverage Connector up to Claude. I figured it's all Medicare policy data, so there are no license terms for me to think about. Is that right?**

No, that assumption is mistaken. The Claude marketplace listing for the CMS Coverage Connector, which supplies Medicare Part B coverage policies from the CMS Coverage Database, warns that its server may return data governed by third-party license agreements. Those agreements include the ones available at https://api.coverage.cms.gov/v1/metadata/license-agreement/. The act of connecting carries the commitment. In the listing's words: "By connecting to this server, you understand and agree to abide by any applicable agreements." The listing says "including" when it points to that address, so the agreements found there are not presented as the complete set that could apply.